A chat panel that opens with nothing in it, in the Claude Code extension for VS Code, calls for two actions in order. Bring the extension up to version 2.1.309 or newer, then open the Command Palette and choose **Developer: Reload Window**. If a notice reading `Claude Code couldn’t load` shows up afterward, it contains its own steps, and those steps are what to try next.